# Troubleshooting: cached pages of an MCP list don't line up

These entries apply to Model Context Protocol (MCP) clients that cache paginated list results under proposal SEP-2549 (created 2026-04-09, Final). A list result is paginated when it includes `nextCursor`, and `ttlMs` is the time-to-live, in milliseconds, that the server attaches. The proposal preserves the design as accepted; consult the current MCP specification for authoritative requirements.

**Symptom: one page expires while another is still fresh.**
This is expected. Every page is an independently cacheable response with its own `ttlMs`, and its freshness clock starts when that particular page was received. Servers MAY also send different values on different pages, for instance a longer TTL on the early pages of a stable list and a shorter one on the final page. Track receipt time and TTL per page.

**Symptom: pages of one request disagree about `cacheScope`.**
That is a server error. `cacheScope`, the field that says who may cache a response, MUST be the same on all pages of a list request. A `"private"` first page makes the remaining pages `"private"` too.

**Symptom: an item appears twice, or one is missing.**
No consistency guarantee exists across pages. When the underlying data changes between page fetches, duplicates or gaps can result, the same trade-off found in paginated HTTP APIs. A client that requires a consistent snapshot of the whole list SHOULD re-fetch from the beginning, sending no cursor.

**Symptom: a cursor that worked earlier now returns an error.**
The cursor has become invalid. The client SHOULD discard all cached pages of that list, including the ones still within their TTL, and re-fetch from the beginning.